**Q: Any concrete example of a speedup at DoorDash after it adopted Claude?**

Andy Fang, DoorDash's co-founder and CTO, gave one involving a code migration. He said a single engineer completed a massive migration in three weeks, and that the same work would historically have taken four engineers over a quarter. "One person did it in three weeks," he told Boris Cherny, creator of Claude Code at Anthropic, in an Office Hours conversation. The figures are Fang's own account. He offered the example while describing results after Claude had been adopted across DoorDash and after he had challenged the team to use AI to get projects done in 3 to 5x less time.